Kateryna Sokolov works in very long Claude Code sessions that get compacted, and she relies on several skills she keeps editing as she goes. She wants to know whether Claude still knows her skills after compaction, and what happened before the summary.

Claude Code 2.1.304 made three related changes. Compaction now sends Claude the skill list again afterwards. The `/reload-skills` command now sends only skills that are new or changed, so after editing one skill she can run it without resending the rest. And in the transcript view, opened with Ctrl+O, the compaction summary now includes the names of the tools that were called earlier. Kateryna can press Ctrl+O after a compaction to see which tools had been used before it.